**Q: I connected five repos for remote Claude Code sessions. Can Claude read all five whenever I'm working in one of them?**

It can't. In remote Claude Code, Claude accesses the repository where you initiate the session, and only that one. Connecting a repository doesn't by itself give Claude access to it: Claude does not access repositories that you have connected but haven't started a session in.

In your case, starting a remote session in one repository means Claude works with that repository, and the other four are left untouched unless you start a session in them.